A plant manager is tired of learning, weeks later, that a defect had already been written up. She asks whether someone has to remember to request a look through old records.

With the claude-for-manufacturing plugin, nobody has to ask. Its nonconformance report (NCR) contract has the recurrence search, the hunt for earlier cases of the same problem, run when the NCR is written, not on request. The stated reason is that the moment of detection is the only moment anyone is looking.

Two fields show her what happened. `history_searched` is a required boolean. `related_records` is a list of objects, and each one gives the record's ref, its date, what matched, and whether the fix held. That list is marked as a field that degrades rather than one that is required.